**Can a Claude Code Security webhook's project coverage setting be edited later?**

No. Once an outbound webhook exists in Claude Code Security, the setting that picks its coverage stays as it was chosen. A webhook made for one scan project (`single_project`) can't later be switched to projects shared with the organization (`organization_shared_projects`) or to every project in the workspace (`all`). This unchangeable setting is the webhook's scope, and it shows up as the optional `scope` field of `claude_code_security_webhook_created` in the Claude Compliance API activity feed.